A workspace administrator at a game studio is asked to make an agent's status alerts appear in the team's channel. Someone currently pastes them over from a terminal.

A `Notification` hook in the Claude Agent SDK, a callback that receives the agent's system notifications, can post them to Slack. It needs a Slack incoming webhook URL, which the administrator creates by adding an app to the Slack workspace and enabling incoming webhooks. A Python helper then POSTs JSON with a `text` field:

```python
def _send_slack_notification(message):
    data = json.dumps({"text": f"Agent status: {message}"}).encode()
    req = urllib.request.Request(
        "https://hooks.slack.com/services/YOUR/WEBHOOK/URL",
        data=data,
        headers={"Content-Type": "application/json"},
        method="POST",
    )
    urllib.request.urlopen(req)
```

The hook calls it with `await asyncio.to_thread(_send_slack_notification, input_data.get("message", ""))` inside `try`/`except` and returns `{}`. Each message lands in the webhook's channel prefixed with `Agent status:`.